Copying an agent definition from a Claude API tutorial gives a knitting-pattern marketplace a starting point, but the definition is incomplete for Claude Managed Agents on Amazon Bedrock (beta). A new agent there needs two things: an inference profile ID and an IAM role.

The inference profile ID of a Claude model goes in `model` (`Model` in C# and Go). In a US region, an example is `us.anthropic.claude-sonnet-5-5`. Its prefix determines where the model runs. Model IDs from Claude in Amazon Bedrock (`bedrock-mantle`) don't work with Claude Managed Agents.

The role goes in `execution_identity` (`executionIdentity` in Java and PHP, `ExecutionIdentity` in C# and Go), which Amazon Bedrock requires. It names the IAM role that the agent's sessions run as, unless a session names another. That role needs different permissions from the role that signs the requests.